**Q: I always took `read:compliance_org_data` to be just org names and such. Is it safe to describe it that way in our key inventory?**

That description would understate it. Organization metadata (names, types, roles, and groups) is one part of what the scope opens on an Enterprise Admin API key. It also reads effective settings and security posture through the Compliance API.

Beyond that, it crosses into two other APIs: the key can call every `GET` endpoint of the Plugins API and every `GET` endpoint of the Connectors API, which is in beta. Record those in your inventory too. All of this access depends on the Compliance API being on, since Compliance API scopes work only in that state.